The Binder Gauntlet back-tests page requires that control sequences go through the very screen a design session used for its panel, with nothing changed: the same programs, settings, construct, alignment, seeds and best-of-n rule. Results are then reported for each program and combined, placed beside the panel's range, using the table format of Part 3 of the Binder Gauntlet rubric (`rubric.md`).